**Thinking of dropping our delete step entirely, since Claude's Files API now lets the Go SDK set an expiry on upload. Expired means erased, right?**

Don't assume that. An expiry set with `ExpiresInSeconds` in the Claude API Go SDK is not a guaranteed-deletion control. What you can rely on is that a message referencing the expired file fails, and that says nothing certain about the file being erased. Before your data handling depends on expiry, read the File expiration section at `https://platform.claude.com/docs/en/build-with-claude/files.md` and decide from there whether the delete step can go. The explicit removal method, `client.Files.Delete`, remains available under the same `client.Files` that handles uploads.